**How to start tracking Claude Code adoption, spend and engagement**

These steps follow the Claude Code ROI guide by Kashyap Coimbatore Murali, published in the anthropics/claude-code-monitoring-guide repository.

**1. Confirm that telemetry works.** The guide's quick check prints metrics to the console:

```bash
export CLAUDE_CODE_ENABLE_TELEMETRY=1
export OTEL_METRICS_EXPORTER=console
export OTEL_METRIC_EXPORT_INTERVAL=1000
claude -p "hello world"
```

If Claude Code hangs, telemetry may require a clean Claude Code installation. The repository's `troubleshooting.md` and the official Claude Code troubleshooting docs cover common issues.

**2. Track adoption.** Use `claude_code.session.count`, the number of CLI sessions started, to follow overall adoption of the tool and how frequently it is used.

**3. Watch acceptance.** The metric `claude_code.code_edit_tool.decision` records permission decisions for the code editing tool. It shows how often developers accept or reject suggested changes.

**4. Follow the money.** For budget tracking and cost analysis, read `claude_code.cost.usage`, which gives the cost per session in USD.

**5. Break down tokens.** `claude_code.token.usage` reports token consumption by type: input, output and cache. The guide suggests it for understanding usage patterns and optimizing costs.

**6. Sort sessions by length.** How long developers stay in a session helps identify engagement patterns. The guide uses three bands. A session shorter than 5 minutes counts as a quick question or fix, one lasting 5-30 minutes counts as feature development, and anything longer than 30 minutes counts as a deep work session.